# Two Sentry Authorizations in the Sentry Triage Quickstart

The Sentry triage quickstart, in `managed-agents/sentry` of Anthropic's claude-quickstarts repository, schedules a Claude Managed Agent that reviews Sentry issues through Sentry's hosted MCP server. It authorizes against Sentry twice, and the duplication is intentional.

The first authorization belongs to Claude Code. The Sentry plugin for Claude Code has its own MCP OAuth, and the user signs in with `/mcp`. Guided setup uses this connection to list organizations and projects and to confirm the target with the user. Claude Code owns this credential and does not expose it.

The second authorization belongs to the scheduled agent. It is an `mcp_oauth` credential stored in a vault, the Managed Agents resource that holds credentials on Anthropic's platform. The vault owns it, and Anthropic refreshes it.

Because each credential has its own owner, the quickstart's `skill.md` sets two prohibitions. Claude Code's credential files are never to be inspected or copied. A Sentry token is never to be placed in `.env`, in the shell environment or in the agent prompt.

The vault credential reaches Sentry without passing through the agent's container. An `mcp_oauth` credential is keyed by `mcp_server_url`. When a session's agent declares an `mcp_servers` entry with exactly that URL, Anthropic attaches the token to the connection outside the sandbox. Since the container never holds the token, a prompt injection has nothing to read. The match must be character for character between the agent's `mcp_servers[].url` and the credential's `auth.mcp_server_url`. In this quickstart both values are `https://mcp.sentry.dev/mcp`.